The workspace sets the boundary for two things in Enterprise Frontier Safeguards (EFS). The first is coverage, since EFS applies to every request in a workspace that has it on. The second is encryption, since a customer-managed key encrypts the data of that workspace. Using such a key is optional. A platform that offers EFS to its Claude customers, which is in beta, can carry many customers' requests in one of these workspaces.